Priya runs a small language school and wants live video lessons on its website. Her developer asks whether she wants a whole call screen dropped into one spot on the page, or separate pieces such as chat and a participant list placed around her own layout.

The ui-toolkit skill of the partner-built Zoom plugin, in Anthropic's knowledge-work-plugins repository, describes both as ways to use the Zoom Video SDK UI Toolkit, a prebuilt video interface library for the web. Composite mode puts the full UI in one container. Components mode uses individual UI pieces.

For the whole screen, one call is the starting point:

```javascript
uitoolkit.joinSession(container, config);
```

For separate pieces, component methods follow the join:

```javascript
uitoolkit.showChatComponent(container);
uitoolkit.showUsersComponent(container);
```

The skill warns never to call components before `joinSession`, and its learning path starts beginners on Composite.